**Q: I came across a RavenDB plugin in the Claude marketplace. What does it actually do? Is it a hosted service?**

It is not a hosted service. The RavenDB plugin in the Claude marketplace is a local MCP diagnostics server for RavenDB, and its listing describes it as read-only. MCP is the protocol through which an AI agent calls tools that a server exposes. In this case the server runs locally, you point it at a RavenDB cluster, and the agent uses its tools to look at the cluster's state for diagnostic purposes. Because the server is read-only, its role is inspection: it reports on RavenDB without writing to it.